Lucía inherited a half-finished setup from a coworker who moved teams. His note says the identity provider for Claude is already in the game studio's AWS account, but she wants proof before building a role on it.

For a Claude Tag AWS role connection, the IAM OpenID Connect (OIDC) identity provider can be confirmed with one AWS CLI command:

```
aws iam get-open-id-connect-provider --open-id-connect-provider-arn <provider ARN>
```

Lucía checks two fields in the output. `Url` should be `identity.anthropic.com/agents`; the missing `https://` is normal, because AWS stores the URL without it. `ClientIDList` should contain `sts.amazonaws.com`, the audience of Claude's tokens.

The `/agents` path deserves a close look. If the provider has the bare hostname or another path, every sign-in by Claude fails later with an invalid-token or provider error from AWS.